After an upgrade, a build engineer called Owen notices new warnings on the machines where his company runs Claude Code sessions itself. They appear session by session and concern how repositories are being cloned. He wonders what changed.

The explanation lies in Claude Code 2.1.267, which altered the self-hosted runner's `--use-anthropic-git-proxy` option in two ways. First, the option is now reported to the server at registration, the moment the runner registers itself. Second, the option now prints a warning for each session that still clones through the legacy git proxy. Each warning Owen sees therefore corresponds to one session that is still cloning by way of that legacy git proxy, which is why the message repeats for every such session.